$297 in API costs was enough to complete one $50k contract. A whole programming language named "cursed" took 3 months to create, and Y Combinator hackathon testing produced 6 repositories overnight. All three outcomes are credited to the Ralph approach of running an AI agent in a continuous loop on one prompt, and they are claims listed under "Real-World Results" in the README of Anthropic's Ralph Loop plugin for Claude Code.